**I'm new to the Zoom Meeting SDK Web, and on phones several features seem to be missing. Did I configure something wrong?**

Probably not. According to the troubleshooting guide in the partner-built Zoom plugin (anthropics/knowledge-work-plugins), four features are not supported on mobile browsers: sending a screen share, virtual backgrounds, whiteboard editing and remote control. The guide's advice is to detect a mobile device from the user agent string and adjust the interface, hiding the buttons for features that cannot work there.

```javascript
const isMobile = /iPhone|iPad|iPod|Android/i.test(navigator.userAgent);
if (isMobile) {
  // Hide unsupported feature buttons
}
```